Picture a teammate answering a Safety Case by file, after which a script submits a different finding through Anthropic's Safety Cases API (beta). The file came first, so it stands, and the script's request is refused with a 400 error. Resending exactly the same response would have returned 200 with no effect. The refusal of a differing, otherwise valid response is identified by `case_closed` in `error.details.error_code`.